**Q: I added a token to my Zoom Meeting SDK join call like everyone says to, and it worked earlier today, but now I'm getting 4013. Any idea what I should look at?**

Start with the token's expiry. In the Zoom Meeting SDK for Web, error 4013 means the OBF token (App Privilege Token) or the user's ZAK token was either not provided or is invalid. The response looks like this:

```json
{
  "meetingStatus": 3,
  "errorCode": 4013,
  "errorMessage": "The OBF or ZAK token is not provided or invalid. Make sure it's not expired or malformed."
}
```

The Zoom plugin in Anthropic's knowledge-work-plugins repository lists three fixes for 4013: check the token's expiration, because OBF tokens expire; verify that the token format is correct; and regenerate the token if it has expired.